Auto, shown as "auto" in the model picker, is how the model router appears in unified Claude. The router is in beta for Enterprise plan organizations. When someone starts a new chat on Auto, Claude reads their first message and picks both the model and the effort level for that conversation. It chooses among Haiku 5.5, Sonnet 5.5, and Opus 5.5. That set can't be configured, and it may change over time.